**Annotated email: what to raise with Anthropic before accepting the EFS terms**

An admin on Claude Models on Google Cloud (Anthropic managed) drafts this message to the Anthropic account team about Enterprise Frontier Safeguards (EFS). A note follows each paragraph.

> We'd like EFS for our internal engineering tools. Is our organization approved?

EFS is in beta and open only to eligible organizations. One that Anthropic hasn't approved applies first. Stating the purpose matters, since EFS is restricted to internal use unless Anthropic approves the company to offer it to customers. It comes under the company's agreement with Anthropic, such as the Internal use only terms, the Commercial Terms of Service and the Service Specific Terms.

> Attached is a list of the Anthropic access programs that each of our organizations uses.

Some access programs can't be combined with EFS, so the account team or Anthropic support should be told which ones are in use. The Cyber Verification Program is compatible with EFS.

> Which of our organizations and workspaces already have Access Transparency?

The account team can answer this. Access Transparency records Anthropic personnel access to the data that it covers. If the company were later approved to offer EFS to customers, different rules for it would hold in the organization carrying customer traffic, and only there.

> We've told the owners of our other organizations that we plan to accept.

Acceptance reaches past the workspaces planned for EFS. It starts the Compliance API recording activity for this organization and for any other eligible organization linked to the same Verification Portal profile, and an organization linked afterward can get it too. It also lets an Organization Admin turn off Anthropic Human Review.